Gabriel operates a Model Context Protocol (MCP) server whose customers upgrade their clients at different times. A mature add-on he supports has announced an incompatible change, and he considers inventing a "v2" name to keep old and new customers apart.

For a Stable extension, no new identifier is needed. Under SEP-3392, the MCP Extension Lifecycle created 2026-09-25, breaking changes appear only in a new revision keyed to a core protocol revision. A pair of peers gets the behavior defined for the protocol revision they negotiate, so Gabriel's server selects behavior per connection partner from that negotiated revision. Older clients are protected because a revision MUST NOT change the behavior already defined for an earlier protocol revision.

One exception remains: a new identifier is used only when the old and new behavior must coexist under one protocol revision.